Intuit QuickBooks, a plugin in the Claude marketplace for QuickBooks Online bookkeeping, handles transaction and account work. Its listing says that it can categorize transactions, match transactions and reconcile accounts. These tasks appear in the listing alongside running reports such as the P&L (profit and loss) and the balance sheet.